Amara, a data analyst at a grocery chain, registered a prompt on her MCP server that takes a database table name. There are a great many tables, and she wants matching names suggested once a colleague has typed the first few letters.

MCP completion provides autocomplete for the arguments of registered prompts or resource templates. The `build-mcp-server` skill of the `mcp-server-dev` plugin (anthropics/claude-plugins-official) shows it in TypeScript: the argument in `argsSchema` is wrapped in `completable`, with an async function that receives the partial text and returns the matching values.

```typescript
server.registerPrompt("query", {
  argsSchema: {
    table: completable(z.string(), async (partial) => tables.filter(t => t.startsWith(partial))),
  },
}, ...);
```

The skill's server-capabilities reference rates completion as low priority unless the prompts have many valid values. Amara's long table list is the kind of exception it has in mind.